**Q: We haven't settled on our final hostname, and we'll probably need more callback URLs. Can we publish our Sign in with Claude app now and tidy that up afterward?**

Settle both first. For Sign in with Claude, a beta service, edits made after publishing can trigger a review and restrict who is able to sign in.

Before submitting in the Claude Console, make sure the homepage's hostname is the one you'll keep. Also register every redirect URI you need, meaning each address the browser returns to after sign-in. Timing matters for those URIs: one added later has to be on a proven domain, which is a domain you've shown you control. The domain rules make exceptions, such as URIs on `localhost`, `127.0.0.1`, or `[::1]`.